**Q: Which endpoints read or change one member's spending cap in Claude Enterprise?**

Use the spend limits resource of the Claude Enterprise Admin API, which is in public beta for Enterprise organizations with usage credits enabled. It has four endpoints:

```
GET    /v1/organizations/spend_limits/effective
GET    /v1/organizations/spend_limits/{spend_limit_id}
POST   /v1/organizations/spend_limits
DELETE /v1/organizations/spend_limits/{spend_limit_id}
```

Together they let you read each member's effective limit (the cap on usage credit spending that actually applies to them) and their period-to-date spend, and set or clear a per-user override, which is a limit written for one specific member. They answer three questions: what limit applies to each member, where it comes from, and how close the member is to it.